**Q: I keep seeing "skill-creator" mentioned around Claude plugins. What is it, and where does it live?**

skill-creator is a plugin kept in Anthropic's GitHub repository anthropics/claude-plugins-official, in the folder `plugins/skill-creator`. That repository holds Anthropic's own plugins for Claude and the `claude-plugins-official` marketplace for Claude Code, and its `/plugins` directory is reserved for internal plugins that Anthropic develops and maintains.

The plugin has three jobs. It creates new skills, it improves skills that already exist, and it measures how well a skill performs. Its README sums this up in one sentence: "Create new skills, improve existing skills, and measure skill performance." Despite the name, building a skill is only the first of those three purposes.